**Q: I'm a first-year teacher. If hints that give away the answer are off the table, what help can my below-grade math students actually get from the k12-lesson-differentiation skill?**

The math reference for Anthropic's k12-lesson-differentiation skill lists five acceptable scaffolds under rule R4. Sentence supports give students a frame, such as "I know ____ and ____. The part I don't know is ____." Visual organizers are allowed when they match the mathematical concept. Manipulative or concrete prompts can bridge to the abstract task. Word banks are fine for vocabulary, but not for choosing the answer. Reduced complexity is accepted when it comes with an explicit transfer step back to the original problem, for example: "Try with these first, then apply to the original problem."